**Parse, perform, report**

Parsing the arguments the user provided comes first, performing the requested action using allowed tools comes second, and reporting results back to the user comes last. This three-step sequence is what Claude is told to do on invocation of one of Anthropic's sample skills for Claude Code, whose `allowed-tools` frontmatter field lists Read, Glob, Grep and Bash. The skill is example-command, located in the example-plugin at `plugins/example-plugin/skills/example-command/SKILL.md`.